A product counsel has just added meeting-summary tools to her team's list of conditionally allowed AI uses. She then opens an assessment written last quarter and finds that it reads exactly as before.

This is the described behavior. According to the `/ai-governance-legal:customize` skill, in the AI Governance plugin of Anthropic's anthropics/claude-for-legal repository, a new entry in the use case registry (the profile's list of approved, conditional and never uses) applies going forward. The skill's example explanation says: "`/use-case-triage` will match against this entry on its next run. Existing AIAs aren't rewritten — re-run them if you want the new posture reflected."

An AIA is an AI impact assessment. Her next triage picks up the entry, while last quarter's assessment stays as written until she re-runs it.